# When to update, retry or wait for Code Mode

Updating, retrying and waiting are the remedies for three of the reasons that Claude Code's experimental Code Mode (tool calls made from JavaScript) can fail to start. A version before v2.1.323 should be updated, while v2.1.323 or later calls for a network check, a fresh start, and another attempt on a different day if nothing changes. That sequence answers `it isn't open to your account yet` and `it isn't open to your account in this version`. An update or a later start is the response to `Anthropic has turned it off for now`.